`blocked_domains` lists domains that the Claude API's web fetch tool must never fetch from, and its counterpart `allowed_domains` lists the only domains it may fetch from. Both are optional, and they are mutually exclusive: a tool definition can carry one or the other but not the pair. The definition below uses the blocking form.

```json
{
  "type": "web_fetch_20250910",
  "name": "web_fetch",
  "blocked_domains": ["private.example.com"]
}
```